**We'd like Claude Enterprise to refuse prompts outside working hours. We already use the Compliance API, so can it do the blocking?**

No. The Compliance API acts only after the fact, so the request has already run by the time you can retrieve a record of it. To stop a request before it reaches the model, use Inference hooks.

With Inference hooks, Anthropic sends each governed prompt to your AI security server, an HTTPS service that you or your security vendor operates, and waits for a verdict. Working-hours controls are one kind of rule that such a server can enforce: it returns `deny`, the request is rejected, and the user sees a blocked-by-policy message. Verdicts are only allow or deny, with no rewriting or redaction. Claude Platform organizations (API access through the Platform) are out of scope.